How does an agent learn that it is running low? The maker of a fantasy football analysis bot answered that by hand: a helper function estimates spent tokens and pastes "about 30,000 left" into the conversation between statistics lookups. The estimate is rough and the helper is one more thing to maintain.

Task budgets, a beta feature of the Claude API, produce this signal on the server. After the developer sets `task_budget` in `output_config` and sends the `task-budgets-2026-03-13` header, a budget-countdown marker is injected server-side throughout the conversation. It shows how many tokens remain in the current agentic loop. The figure updates while the model generates thinking, tool calls and output, and also while it processes tool results such as the bot's statistics tables. A supported model such as `claude-sonnet-5-5` paces itself by this marker, which only the model can see.